`updated_at` is the time filter of `GET /v1/compliance/apps/code/artifacts` in the Claude Compliance API. It has four operators that take RFC 3339 timestamps: `gt` (after), `gte` (at or after), `lt` (before) and `lte` (at or before). Several operators in one request are AND-ed to the tightest bound. The filters match an eventually-consistent index, and they never match Artifacts published before the field was recorded, whose `updated_at` is null. Omit the time filter for compliance-complete enumeration.